# ASCII pets and GIF pets compared

The desk pet in Anthropic's claude-desktop-buddy repository, an example ESP32 device for the Claude desktop apps, can be drawn as an ASCII pet or as a custom GIF character. Both kinds cover the same seven states: `sleep`, `idle`, `busy`, `attention`, `celebrate`, `dizzy` and `heart`. Every state has its own trigger and animation, and the state machine is in `src/main.cpp` along with the loop and the UI screens.

**ASCII pets are written as code.** There are eighteen of them, called species. Each has one file in `src/buddies/`, with seven animation functions in it. Species dispatch and the render helpers are in `src/buddy.cpp`. The chosen species persists in NVS storage, and `src/stats.h` holds that choice together with the NVS-backed stats, settings and owner.

**GIF pets are supplied as files.** A character pack is a folder containing `manifest.json` and 96px-wide GIFs. The manifest's `states` object maps each state to a filename or an array of filenames:

```json
"states": {
  "sleep": "sleep.gif",
  "idle": ["idle_0.gif", "idle_1.gif", "idle_2.gif"],
  "busy": "busy.gif",
  "attention": "attention.gif",
  "celebrate": "celebrate.gif",
  "dizzy": "dizzy.gif",
  "heart": "heart.gif"
}
```

On the device, `src/character.cpp` does the GIF decoding and rendering. Supporting material lies outside `src/`. The `characters/` folder offers example packs such as `characters/bufo/`, and the `tools/` folder collects generators and converters, among them `tools/prep_character.py`, which resizes source GIFs into a 96px-wide set.